Sketching a database schema for a chain of climbing gyms, a developer wonders how to model "this Claude setup is active in that Slack space". Some setups belong in a single channel, others across a whole workspace, and she has added a count column in case one is linked twice.

In the Claude Tag API, a beta for Claude Enterprise organizations only, the setup is a Bundle and each link is a Bundle target: a `beta_claude_tag_bundle_target` object on `beta/organization/claude_tag/bundles/targets`. One target records one Bundle attached to one Slack channel or one Slack workspace. A Bundle used in five channels therefore has five targets.

The count column can go. A Bundle is attached to a given channel or workspace at most once, so the table needs one row per pairing and can enforce uniqueness on it.